**The skills list** in Claude holds all your skills. It shows Anthropic skills, which Anthropic creates, tests, and maintains, along with custom skills you've uploaded. For each one you can see when it was enabled or uploaded and a brief description of what it does. A switch next to every skill toggles it on or off, and a disabled skill isn't available to Claude.